A member of a Team or Enterprise plan who looks for Claude Cowork in a browser or on a phone may find no **Cowork** option in the message box, even though the account uses the legacy layout with separate **Chat** and **Cowork** choices. On those plans, running Cowork from the web or mobile depends on a setting that may be disabled for that person. Enterprise plans start with it off. The setting's name is **Cowork in the cloud**.